A structural biologist returns from a long field season, opens the standalone research app she had used for protein analyses, and finds that she can no longer get in. Nothing is broken on her machine. The Claude Science desktop app has closed, and Claude Science is now part of Claude. Access to the standalone app ended on December 16, 2026, and on January 8, 2027 for Enterprise.

Her months of saved work won't be deleted, but they won't appear in Claude on their own either. The move is something each user starts. She goes to claude.ai/move-claude-science and adds her saved Claude Science work to Claude from there. Colleagues who are waiting for their old projects to show up automatically need to take the same step.